Elif's review dashboard, written in TypeScript, lists finished agent runs. Reviewers want to pick an earlier step and put the files back, but the original `query()` stream has already ended.

File checkpointing in the TypeScript Claude Agent SDK handles this by resuming the session. During the first run Elif stores each checkpoint UUID (from a prompt that starts a turn) as an `id` and takes `session_id` from a stream message. Later she starts a second query with the same checkpointing options plus `resume`. The empty prompt opens the connection, and she calls `rewindFiles()` inside the loop.

```typescript
const opts = {
  enableFileCheckpointing: true,
  permissionMode: "acceptEdits" as const,
  extraArgs: { "replay-user-messages": null }
};

const target = checkpoints[0]; // Pick any checkpoint
const rewindQuery = query({
  prompt: "", // Empty prompt to open the connection
  options: { ...opts, resume: sessionId }
});

for await (const msg of rewindQuery) {
  await rewindQuery.rewindFiles(target.id);
  break;
}
```

Files on disk are restored, and the conversation itself is not rewound.